During the first week, a new team member completes the required compliance training, reads the key documentation for the role and meets each teammate in a 1:1. They also shadow key meetings and receive a first small task or project, and the week closes with a check-in with the manager. Anthropic's `human-resources` plugin, in the anthropics/knowledge-work-plugins repository on GitHub, sets out these six items as the Week 1 checklist in the output template of its `/onboarding` skill.